The `CLAUDE.md` file in anthropics/claude-code-playground includes a rule about how entries are written. It asks that prose be kept plain and concise. It then states that entries in this Anthropic GitHub repository of Claude Code setups, skills and demos are shared as-is, and draws the consequence for their wording: "do not promise support or maintenance."